**Q: If I point Claude Security's attack surface analysis at a project, contacting the upstream maintainers stays my job, correct?**

Correct. Stage 1 (Default Attack Surface Reduction) of the Claude Security plugin's attack-surface-analysis skill tells Claude to stop before it publishes or reports anything. Upstream contact, vulnerability reports and public patches are sent by the user, not by Claude. What Claude leaves behind are the gate patches, the proposed changes that close off code reachable by default but unused by default functionality, placed under the stage's `gates/` directory for the user. Claude's own report serves as the writeup that accompanies those patches.